Before shipping a database-migration agent, an engineer starts drafting a "handoff note" prompt so the agent can resume work after its history is shortened. That prompt may be unnecessary. Threshold compaction in the Claude Messages API (beta; header `compact-2026-01-12`, edit type `compact_20260112`) summarizes older context at a token threshold and already comes with a default summarization prompt.

The wording of that default differs from model to model, so the engineer shouldn't assume one fixed text. All the defaults share a purpose: Claude is told to write a summary inside `<summary></summary>` tags holding the information needed to continue the task in a future context window. One of them explains that the raw history may no longer be accessible and asks for anything helpful, "including the state, next steps, learnings etc."

Leaving `instructions` unset (its default is `null`) keeps the model's default prompt in use.